Before every refactor, Marta copies her source folder to a backup directory, because she wants a way back if Claude's edits turn out wrong. In an interactive Claude Code terminal session she can drop the habit for files that Claude edits. Claude Code snapshots those files, and the `/rewind` command restores them from the snapshots.

The setting behind this is `fileCheckpointingEnabled`, a Boolean whose default is `true`, so Marta has nothing to switch on. The key is accepted in any settings file: user (`~/.claude/settings.json`), project (`.claude/settings.json`), local (`.claude/settings.local.json`) or the managed settings an organization deploys.

```json
{
  "fileCheckpointingEnabled": true
}
```

Snapshots stay off if the `CLAUDE_CODE_DISABLE_FILE_CHECKPOINTING` environment variable disables them. `-p` runs and Agent SDK sessions turn checkpointing on by other means.